**Q: Moving to Claude Fable 5.1 partway through a session. Whose thinking does it understand?**

As the model you switch to, Claude Fable 5.1 reads thinking blocks from Fable 5.1, Mythos 5.1, Fable 5, Mythos 5, Claude Opus 5.5, and Claude Opus 5. Claude Mythos 5.1 has the same list. Both also read blocks from Opus 4.8, Sonnet 5, Haiku 4.5, and earlier Opus, Sonnet, and Haiku models.

Six models with preserved thinking are off the list: Fable 5.2, Mythos 5.2, Opus 5.6, Sonnet 5.6, Sonnet 5.5, and Haiku 5.5. If your session ran on Claude Sonnet 5.5, for instance, the API drops those blocks for the Fable 5.1 request, and Fable 5.1 answers without that reasoning. The drop is not an error.